The Figma connector in the Claude marketplace is the Figma MCP server. Its listing sums it up in one line: "Generate diagrams and better code from Figma context." According to that listing, the server helps a user pull in context from Figma and generate high-quality code that aligns with the user's codebase and with the intent of the design. The marketplace page offers it through an "Add to Claude" link.